The `validate-plugins` action in anthropics/claude-plugins-community supports nightly drift detection when run on a schedule. Setting `validate-all-external` to `"true"` makes step 30, the external plugin check, scan all external entries instead of only changed ones, and `skip-local-folders` set to `"true"` turns off the local folder steps. This run catches external repos that were deleted or force-pushed past their pinned SHA.

```yaml
      - uses: anthropics/claude-plugins-community/.github/actions/validate-plugins@<PINNED-SHA>
        with:
          validate-all-external: "true"
          skip-local-folders: "true"
```